At an animation studio, the render farm gets most of the cluster, and an admission policy holds every other workload to a 4 GiB memory ceiling. The team that runs storyboard agents asks whether its upgrade will fit under that rule.

By default it won't. On Kubernetes, each self-hosted Claude Managed Agents 0.20.0 server needs an allowance of 6 GiB, and it doesn't start when a quota or policy caps memory below that.

The studio can raise the policy to allow 6 GiB for each server. Alternatively, it can set `server.resources.limits.memory` to `4Gi`, which keeps the old limits on both memory and session size. That key is a chart value, so it goes in the new copy of the server values file, `cma-server-values.yaml`, outside `server.config`.